# Choosing how often Claude asks before using a connector tool

In the Claude apps, up to three settings determine whether Claude asks before it uses one of a connector's tools.

1. **The tool's permission.** Each tool has a setting such as **Always allow**, **Needs approval**, or **Blocked**, which you change under the connector's tool permissions. The starting value is **Needs approval**, unless the connector comes with that tool already allowed.
2. **The permission mode.** If your message box offers this setting, you pick **Manual** or **Auto** for the entire conversation.
3. **The organization's setting.** This one applies on Team and Enterprise plans.

| What you want | What to choose | What happens |
|---|---|---|
| To approve each use yourself | Leave the tool at **Needs approval** and select **Manual** | Claude asks before it uses the tool |
| No question for one particular tool | Set that tool to **Always allow** | Claude skips the question for that tool |
| Fewer questions across one conversation | Select **Auto** | Claude can use **Needs approval** tools without asking, unless an automated check flags the action as risky |

Two cautions affect the choice. **Needs approval** alone doesn't guarantee a prompt, because **Auto** can bypass it and new conversations can start in **Auto**. Check the mode before you start whenever the first row is your goal.

The second caution concerns Team and Enterprise plans. There, neither **Always allow** nor **Auto** promises an end to prompts: Claude may still ask before using a tool that can make changes, unless an admin allows it.